On Claude Models on Google Cloud (Google managed), Resumable Messages (beta) has two extra triggers for a prompt cache write. The order of a request's JSON fields can cause another write, and so can a change to `max_tokens`. The parameter's spelling differs in some SDK languages:

| SDK language | Name |
| --- | --- |
| PHP | `maxTokens` |
| Java | `.maxTokens()` |
| C# | `MaxTokens` |
| Go | `MaxTokens` |